**How do I download our Claude spend into a spreadsheet? Ideally the whole past year, broken down by person.**

You can export a CSV with per-user, per-model token usage and estimated spend, but a single year is out of reach: a Custom range goes back at most 90 days. In Analytics for your Claude Team or Enterprise organization:

1. Scroll to the "How much is Claude costing?" section.
2. Click "Export spend report".
3. Pick MTD, Last Month, Last 90 Days or Custom.
4. For Custom, set the start and end dates.
5. Click "Download".

The newest data available is from yesterday. Enterprise Admins cannot view Spend, and on seat-based Enterprise plans, spend reports require usage credits to be enabled.